**Closing a plugin usage date range**

A range request to the Claude API's Get Plugin Usage endpoint stops just before its end date, so covering all of April 2026 means ending on May 1. The end, a UTC YYYY-MM-DD date, may not be later than today or more than 366 days past `starting_date`, and it cannot be sent without `starting_date`. Leaving it out means today, fixed at the first page and kept through the whole pagination sequence. This parameter is `ending_date`.

```
GET /v1/organizations/analytics/plugins?starting_date=2026-04-01&ending_date=2026-05-01
```